**I've applied the Terraform for my Google Cloud Storage bucket. How do I get Anthropic to verify it from a script?**

Activate the External Storage. In Enterprise Frontier Safeguards (beta), customer-owned storage keeps a workspace's Sealed Safety Data in a bucket in your own cloud account, and the External Storage is Anthropic's record of that bucket. The Admin API's activate request asks Anthropic to check your setup. It has no body, so in the Python SDK you pass only the record's ID:

```python
import anthropic

client = anthropic.Anthropic()

storage = client.beta.organization.external_storage.activate(
    "estrg_01SDCCSbTxrXDpWc1phhtcfK"
)

print(f"status: {storage.status.type}")
```

Wait 10 minutes after the apply so that the grants take effect. When all of the checks pass, `storage.status.type` becomes `available`.